A user who wants to save a Claude chat into a new note, edit and update a living doc, or capture an idea and recall it later can do so simply by asking Claude after connecting Mem, according to Mem's Claude Marketplace listing. The same connection lets Claude search the Mem AI notebook for context and organize the user's AI workspace.